Leo teaches an evening course in interface design at a community college. Before recommending an AI design tool to his students, he wants to write a handout listing the commands it has for handling documents, working surfaces and the end of a working period.

For the Wonder plugin in the Claude marketplace, which lets Claude create and edit designs on a canvas of real code, the published tool list gives him seven names. Three concern files: `list_files`, `open_file` and `close_file`. One concerns sessions: `finish_session`. The other three concern artboards: `create_artboard`, `get_artboards` and `finish_artboard`. Leo should take care with the two tools that begin with "finish", since `finish_artboard` and `finish_session` are separate entries. He should also copy the singular and plural forms exactly: `get_artboards` and `list_files` are plural, while `create_artboard`, `finish_artboard`, `open_file` and `close_file` are singular.